The Safety Cases API lets a team review messages that automated safety monitoring flagged. On Claude Platform on AWS, four `aws-external-anthropic` IAM actions authorize its routes:

| Action | Routes |
| --- | --- |
| `RevealAccountComplianceReviewCases` | `GET /v1/compliance/review/cases` and `GET /v1/compliance/review/cases/{id}` |
| `RevealAccountComplianceReviewNotices` | `GET /v1/compliance/review/notices` |
| `RevealAccountComplianceReviewItem` | `GET /v1/compliance/review/items/{id}` |
| `RespondToAccountComplianceReviewCase` | `POST /v1/compliance/review/cases/{id}/respond` |

The first action is the only one of the four that covers two routes.